A presentation designer has placed a short caption over a dark blue banner, and the black lettering almost disappears.

White text is a property of the run, the stretch of text inside `<a:r>`. The PowerPoint XML Reference in the pitch-deck skill of the Pitch Agent plugin, part of anthropics/financial-services, puts a solid white fill inside the run's `<a:rPr>` element:

```xml
<a:r>
  <a:rPr lang="en-US" sz="1000" b="1" i="1" dirty="0">
    <a:solidFill>
      <a:srgbClr val="FFFFFF"/>
    </a:solidFill>
  </a:rPr>
  <a:t>White text on colored background</a:t>
</a:r>
```

The nesting is `<a:rPr>`, then `<a:solidFill>`, then `<a:srgbClr val="FFFFFF"/>`. This example also carries `sz="1000" b="1" i="1"` on the run properties. The pattern is offered for dark or colored backgrounds like her banner. The reference reserves direct XML for properties python-pptx does not expose, so she uses this form only in that case, and on a backup copy.